A team that wants drafts measured against its own checklist or policy, with the results appearing in a Slack thread, can give that work to Claude Tag. The job may be one document, a whole folder, a list of filings awaiting verdicts, a revision to be set beside an earlier review, or a sweep that repeats every week on a schedule. In each case the material comes from a tool connected to the channel, and the findings are delivered in Slack to the people who requested them.